**Checking a machine before building an MCP server in Kotlin**

Before starting the Kotlin weather server from the Model Context Protocol (MCP) quickstart, a developer needs to confirm that the machine has a recent enough Java Development Kit and two command-line tools. The tools are `java` and `gradle`, and the minimum version is JDK 17, with later versions accepted too. To confirm that Java is installed, run `java --version` in a terminal.